**I assumed Managed Agents on Amazon Bedrock is identical to the Claude API version, so my agent can fetch URLs there too. Right?**

Not quite. Amazon Bedrock does offer the agent toolset, the built-in tools of Claude Managed Agents, through the Managed Agents API, in beta and for all models. Two tools are missing on that platform, though: web fetch (`web_fetch`), which retrieves content from a URL, and web search (`web_search`), which searches the web for information. An agent design that depends on either one needs rethinking before you move it to Bedrock. For searching, an agent can use AWS's Web Search Tool through Amazon Bedrock AgentCore Gateway.